Deciding who may use a given plugin, and which version of it members receive, is a job that an admin at an eligible Claude Enterprise organization can do from outside tooling. Seeing which plugins the organization has, and publishing a new plugin or a new version, can be handled the same way. Anthropic provides all four of these controls through the generally available Plugins API.